**Planning work from past sessions in Cowork Memory**

To get a work plan informed by earlier Cowork sessions, a user of the Cowork Memory plugin might say "help me prioritize" or "give me a roadmap". Asking "what should we do next" or saying "make a plan" fits the same purpose. One skill in the plugin is meant for these requests: it takes memory context from past sessions and builds the plan with it. That skill is named `make-plan`.